A help-desk assistant opens vendor knowledge bases on behalf of support agents. After loading a page, the developer's code sends back just the word "done", which tells Claude nothing about which tab is open or what address it shows.

With the browser use tool on Claude Platform (`browser_toolset_20260801`), the result of the `navigate` member tool reports the tab it loaded in a `browser_state` content block, next to a text block. The application builds this result itself, since it runs the browser. The `content` of the `tool_result` looks like this:

```json
[
  { "type": "text", "text": "Navigated to https://example.com/docs" },
  {
    "type": "browser_state",
    "tabs": [
      {
        "tab_id": "tab-1",
        "title": "Documentation",
        "url": "https://example.com/docs",
        "active": true
      }
    ]
  }
]
```

Here the tab entry gives its `tab_id`, `title`, `url`, and `active` flag. The enclosing `tool_result` also carries the matching `tool_use_id` and `"toolset_name": "browser"`.